A perf column, one of the performance fields shown in the claude-api skill's full eval report viewer, depends on the eval runner emitting the matching field. Every such column is expected to contain non-trivial values. One filled entirely with `$0.000` or `0` means that the runner never wrote the field. Catch this while verifying `report.html`, fix the cause, and rebuild before handing the report over.